A 429 error partway through an analysis of PayPal data can mean that requests came too quickly. Repeated calls in a short span, such as a loop over several date ranges, may lead PayPal to rate-limit this call:

```
list_transactions
```

If no retry logic exists, the analysis breaks off in the middle instead of degrading gracefully. Anthropic's Small Business plugin lists this risk as a gotcha in its content-strategy skill, titled "PayPal rate-limiting on repeated calls."